**I thought versioning agent configs was on me: Git tags, redeploys, the lot. Is that still true with Claude Managed Agents?**

The server now keeps versions for you. Claude Managed Agents (beta) persists every agent you create, and each update that changes the agent yields a new server-side version. When you create a session, you can pin it to a specific version through the `version` field of the agent reference. In Python:

```python
session = client.beta.sessions.create(
    agent={"type": "agent", "id": agent.id, "version": agent.version},
    environment_id=environment.id,
)
```

Promoting a revised agent means pinning sessions to the newer version, and rolling back means pinning them to an earlier one. Neither step requires a deploy.